Upgrading a classic Claude project to the new version, which is in public beta on Team and Enterprise plans, is optional and happens one project at a time. The original project is archived during the upgrade and can be restored. Work done in the new project doesn't move back to the original, however. Tasks that ran in Claude Desktop stay on that computer after an upgrade.